**A long-untouched proxy stops working**

Mei inherited a proxy that nobody had updated in a long while. One morning the Claude Code sessions behind it fail, and an error says the proxy's version `is no longer supported`.

For the self-hosted Agent Proxy, this means that Anthropic has stopped serving that version, and updating the proxy is the fix. Mei does so by updating the proxy's Claude Code, since each Claude Code version pins one proxy version. The proxy changes version only on restart. She first checks whether an in-place update is appropriate, updates every copy of the proxy, and then updates its runners.

One warning applies if the secrets file has an `identity:` entry: a newer proxy can allow cloud calls that the current one refuses. Before updating, she limits the entry's hosts and the cloud identity's grants, and sets the variable that blocks dangerous cloud calls.